**Titles or token count: which one for a "Claude is thinking" indicator?**

*Model is Claude Opus 5.6. Summaries come too late to help.*

Pick by what you want users to see. Claude Opus 5.6 and Claude Sonnet 5.6 send a thinking summary only after the reasoning ends, and the Claude API offers two ways to show progress in the meantime.

To show *what* Claude is working on, request thinking titles in place of summaries with `display: "titles"`. Each `thinking_delta` event that has text then carries one title.

To show *how much* Claude has thought so far, stream an estimated token count. This feature is in beta and needs the `thinking-token-count-2026-05-13` beta header, which adds `estimated_tokens` to `thinking_delta` events.